# Mapping usage rows onto a warehouse table

A table for data from the Usage and Cost Analytics API (beta) follows the row shape of `GET /v1/organizations/analytics/usage`. This Python SDK query yields one row per model per day:

```python
client = anthropic.Anthropic()

rows = client.beta.organization.analytics.usage.list(
    starting_at="2026-09-01T00:00:00Z",
    ending_at="2026-09-08T00:00:00Z",
    time_bucket_width="1d",
    group_by=["model"],
    limit=10,
)

for row in rows:
    print(f"{row.starting_at} {row.group.model}: {row.usage.total_tokens}")
```

**Expect gaps and a non-chronological order.** A model with no usage on a given day produces no row, and rows arrive with the largest `total_tokens` first.

**Dimension columns must be nullable.** The `group` object holds the dimensions. Under `group_by=["model"]`, `model` is filled in and the rest come back `null`: `product`, `context_window`, `inference_geo`, `speed`, `slack_channel_id`, `claude_tag_category`, `claude_tag_user_id`, `rbac_group_id`, `workspace_id`, `service_tier`, `user_profile_id`, `agent_id`, `environment_id`, `deployment_id`, `session_id`, `actor`, `actor_type` and `api_key_id`.

**Metric columns come from `usage`.** Two of its members are nested objects, which a flat table has to unpack:

| Kind | Fields |
| --- | --- |
| Input | `uncached_input_tokens`, `cache_read_input_tokens` |
| Cache creation | `cache_creation.ephemeral_5m_input_tokens`, `cache_creation.ephemeral_1h_input_tokens` |
| Output and total | `output_tokens`, `total_tokens` |
| Counts | `requests`, `server_tool_use.web_search_requests` |

**Some fields belong to the response, not the row.** The rows sit in `data`. Beside that array are `has_more`, the `next_page` token and the `data_refreshed_at` timestamp.